The Todoist plugin in the Claude marketplace lists 24 tools. Going by their names, they cover eight kinds of things in Todoist: tasks, projects, sections, comments, activity, collaborators, assignments and workspaces. Examples include `add-tasks` for tasks, `update-projects` for projects, `find-activity` for activity and `list-workspaces` for workspaces. The listing presents the tools alphabetically, from `add-comments` to `update-projects`, and gives each one by name only.